**`--load-args-file <file>` in the MCP Inspector**

`--load-args-file <file>` feeds arguments to an MCP Inspector load test from an NDJSON file with one JSON object per line. Each call takes the next row in turn, and the rows cycle. Adding `--load-args-random` picks a random row instead. The row is merged over the `--tool-arg` and `--tool-args-json` arguments, and it wins when both set the same key. Placeholders inside a row, such as `{{seq}}`, are substituted as well.

```bash
mcp-inspector --cli <server> --method tools/call --tool-name search \
  --load --load-args-file args.ndjson --load-duration 30
```